The RailCore connector for Indian Railways questions in Claude requires signing in with a RailCore account, and a user without one can create it during sign-in. Saved trips, train watches and preferences belong to that account. The user can disconnect Claude at any time on railcore.tech under Account, Sign-in and security, Connected apps.